A small team builds a recipe assistant on the Claude API and wants quicker replies. The trouble is that they judge answer quality by reading a few outputs after each change, with no repeatable test. They worry that speeding things up will turn into a separate project on testing or prompts.

The Claude API skill's `/claude-api latency-optimize` workflow, which cuts time per completed task, can hand over to related workflows in the same skill: `build-eval`, `prompt-audit`, `hillclimb` and `preserved-thinking-migration`. The missing test matters here. The workflow calls a change a win only when the project's eval, its repeatable quality check, shows quality held and a measurement shows the wait fell. Without an eval, changes remain proposals and timings are labeled "quality not checked".

Agreeing to a handover only starts the related workflow. Its sign-offs and billed runs each still need their own yes.